**Getting one MCP server's full tool schemas on the first turn**

Tool search, the Claude Agent SDK feature for large tool sets, can defer MCP (Model Context Protocol) tools. To keep one particular server's tools out of that deferral and have their complete schemas ready for the first turn, add `alwaysLoad: true` to that server's config. Startup then holds for those tools, under the same cap that `MCP_CONNECTION_NONBLOCKING` set to `0` uses: 5 seconds unless `MCP_CONNECT_TIMEOUT_MS` says otherwise. No delay occurs for a remote server whose tool list is cached, because the cache provides the tools with no connection needed.